When a request from Claude Code gets a 529 overloaded response, the retry waits according to a backoff that has a maximum delay. Someone who wants that ceiling to be higher, so retries can wait longer, has had an option since October 9, 2026. Version 2.1.296 introduced the environment variable `CLAUDE_CODE_OVERLOADED_RETRY_MAX_DELAY_MS` for raising the maximum.